A pull request shows a neutral check with the title **Nothing ran, not blocking: no file is covered**, and GitHub treats it as passing. This is the normal outcome under an enforced Claude Approvals policy when no rule covers any of the changed files and GitHub requires the check on the default branch. Without that requirement, normally no check shows up. The partial case differs: if only some changed files lack a covering rule, Claude Approvals sets requirements for the covered ones alone, although it can still ask for one person on a protected file, a file that controls review.